**`display_name` on `anthropic_skill` can't change in place**

`display_name` is one of two values whose change makes Terraform replace an `anthropic_skill`; the other is the `name` in `SKILL.md`. Replacement deletes all versions of the skill. In the Anthropic Terraform provider, `deletion_protection` defaults to `true` on this resource, and a plan that includes a replacing change fails while it's on. Turn protection off before making either edit. The provider reads the setting from state, so the switch-off needs its own earlier apply.